# Undo as a fix for a failed prefix check

An undo puts back whatever your code changed ahead of a thinking block. It's an option when the change behind the Claude API's 400 "The block is bound to a different conversation" was recent. On preserved-thinking models such as `claude-mythos-5-2`, thinking from before the change becomes valid again. Thinking produced since the change now fails, so you either remove it or keep sending `thinking.block_binding.prefix_mismatch_behavior` as `"drop_block"`. That value, sent with the beta header `thinking-binding-controls-2026-08-01`, has the API drop invalid blocks.